Google Meet was the video platform where Claude could join calls as a participant as of November 12, 2026, and according to Anthropic other conferencing platforms were "coming soon." Two plans were getting the feature at that point, Team and Enterprise, with the beta rollout just beginning. These were the availability terms at the launch of Claude Meetings.